**`POST` does double duty for Claude Tag domain entries**

`POST` is the method for both creating and updating a domain entry (an allow or block entry in a Bundle) with the Claude Tag API, a beta for Claude Enterprise organizations only. The path decides which operation runs. Without an ID, the request adds an entry. With an entry's ID, it updates that entry. In either case the response is the entry.

```http
POST https://api.anthropic.com/v1/organizations/claude_tag/bundles/{bundle_id}/domains
POST https://api.anthropic.com/v1/organizations/claude_tag/bundles/{bundle_id}/domains/{domain_id}
```